**Sometimes I'm just poking around LogRocket and sometimes I'm chasing one exact bug. Should I word my prompts to the LogRocket plugin for Claude Code differently in each case?**

Yes, the plugin's marketplace listing gives separate advice for the two situations. For open-ended investigation, use natural language, and the LogRocket plugin will route the request to the right tool. For targeted debugging, be specific, which the listing says gets more precise results. It names four details worth including: URLs, user identifiers, time ranges and custom events. When you are chasing a single bug, put whichever of those you know into the prompt.